**Backfilling half a year of Claude spend**

Loading March through August 2026 into a warehouse takes at least six calls, one per calendar month for instance, because a request to the beta Usage and Cost Analytics API spans no more than 31 days (only 24 hours with per-minute `1m` buckets). Claude's legacy Usage and Cost API allowed an arbitrary range that you paged through by bucket. History is bounded too: nothing before January 1, 2026 or older than 456 days is a valid `starting_at`. Any call that sets `time_bucket_width` must also supply `ending_at`.